**Indeed integration for Claude: which tools?**

Two. The Claude marketplace listing for Indeed on claude.com names them under its "Tools" heading:

```
search_jobs
get_job_details
```

Tools here are the named functions that the integration makes available to Claude. The Indeed listing shows `search_jobs` and `get_job_details` by name only. Alongside the tool names, it describes the integration as able to search and retrieve job listings, access detailed job descriptions and requirements, and provide direct job links to users. No third tool appears in the Indeed listing.